**I'm sizing up the Remote connector for Claude. How many tools does it list, and do the names follow a pattern?**

The Claude marketplace listing for Remote MCP, Remote's connector for its global employment infrastructure, names 24 tools. Every name begins with one of two prefixes, `get_` or `list_`. Examples with the first prefix are `get_home_address`, `get_payslip_breakdown` and `get_work_calendar`. Examples with the second are `list_bank_accounts`, `list_contractor_invoices` and `list_employee_documents`. Judging by their names, the 24 tools span personal and banking data, payroll, time off and calendars, expenses, contractor invoices, career goals and feedback, and documents.